Enterprise Frontier Safeguards (EFS) on Amazon Bedrock, a beta feature, must not be used for traffic that includes protected health information (PHI). A Business Associate Agreement (BAA) with your cloud provider does not lift the restriction. Whether or not such an agreement exists, any traffic that contains PHI has to stay out of EFS on Bedrock.